**As a bookkeeper I want to check the formula. How exactly does the tax-season-organizer skill in Anthropic's Small Business plugin compute self-employment tax?**

It works in three steps, using 2025 tax-year figures:

```
SE tax base     = net profit × 92.35%
SE tax          = SE tax base × 15.3%
Deductible half = SE tax ÷ 2
```

The 7.65% reduction in the first step accounts for the employer-equivalent deduction. The 15.3% rate in the second step combines 12.4% for Social Security and 2.9% for Medicare, and the Social Security portion applies only up to the wage base, which is USD 176,100 for 2025. Finally, half of the self-employment (SE) tax is deductible and reduces taxable income. Check these figures against the tax year in question before relying on them.